**Q: I use Claude chat daily and I'm fairly good at it, but I'm still babysitting every step. How do I get beyond that?**

That limit comes with chatting. As the Claude Academy course AI Fluency for Scientists (beta) puts it, in a chat you direct every step, so the AI saves you time only while you are there.

The course's section "Learn to work agentically" addresses this. It shows how to hand over a whole workflow and how to know whether you can trust the result. You finish the section with two things: a tested skill that does part of your work the way you would, and an agent that reports on your field every week. The course is intended for working scientists in the life sciences.